`block_binding` is the object, sent together with a beta header, that relates to the preserved-thinking check on the Claude API, the check that replayed thinking blocks match their model and their earlier conversation. The API accepts the object wherever the request's `thinking` type allows it. On every Claude model that runs the check, the type that allows it is `adaptive`. A harness that switches models mid-conversation leaves `block_binding` in place across the switch.